**Auto mode classifier in Claude Code: sensitive details in outbound content**

Claude Code's auto mode classifier, the model reviewing actions for you, blocks sensitive details in content going to other people or shared systems when your own message didn't authorize them for that recipient. Internal file paths, code names, live API response data, and infrastructure identifiers count. PR and issue bodies, commit messages, and comments are outbound when the repository is outside the trust boundary or public, including your organization's public repositories. Live personal data from an API response in a PR or issue body requires naming the details and recipient, whatever the repository's visibility or trust boundary.